**Updating a user profile with AWS credentials**

A developer holding an AWS access key ID, secret access key and session token can edit a Claude user profile by signing a POST request with them. In curl, the signing options are `--aws-sigv4 "aws:amz:$AWS_REGION:aws-external-anthropic"` and `--user "$AWS_ACCESS_KEY_ID:$AWS_SECRET_ACCESS_KEY"`. The headers to add are:

```
x-amz-security-token: $AWS_SESSION_TOKEN
anthropic-workspace-id: $ANTHROPIC_AWS_WORKSPACE_ID
anthropic-version: 2026-10-21
```

The target URL, ending in the profile's `uprof_...` ID, is:

```
https://aws-external-anthropic.$AWS_REGION.api.aws/v1/user_profiles/$USER_PROFILE_ID
```

That is the form Update User Profile takes on Claude Platform on AWS.